**Comparison: Legacy ZDR and ZDR with Enterprise Frontier Safeguards**

Zero data retention (ZDR) means that neither Anthropic nor a cloud provider retains an enterprise's data. Enterprise Frontier Safeguards (EFS), which Anthropic announced as a public beta on November 23, 2026, stays compatible with ZDR and adds a form of detection that works across requests.

| | Legacy ZDR | EFS |
|---|---|---|
| Safeguard | Claude's classifiers, which work in real time | Adds automated safety monitoring as a second defensive layer |
| What is examined | Individual requests | Many requests |
| What it looks for | Whether a request might cause harm | Patterns of misuse |

Anthropic's reason for the second layer is that sophisticated attacks generally span multiple queries, each of which might appear harmless in isolation.

EFS lets Anthropic examine many requests without storing customer data, because the monitoring system analyzes data kept entirely on customer-controlled infrastructure. The customer brings their own storage, and once EFS is live with the customer's own bucket, inputs and outputs are deleted promptly after being written there. Anthropic keeps no copy, and neither does the cloud provider. Control of the stored data sits with the customer, who sets access policies, configures audit logging and encrypts safety data with their own keys.

The storage itself can be Amazon S3 or Google Cloud Storage in the customer's own account, depending on where Claude is used. Charges for it come from the cloud provider in the usual way and include reads, writes and key operations, along with any applicable network transfer.